**Q: What identifies a Zoom Video SDK session in RTMS webhooks, and which events mark its start and end?**

The payload ID is `session_id`. As set out in the RTMS webhooks reference of the partner-built Zoom plugin (anthropics/knowledge-work-plugins), Zoom Video SDK uses a Video SDK App, the start event `session.rtms_started` and the stop event `session.rtms_stopped`. Here is the start event, sent when the stream is ready:

```json
{
  "event": "session.rtms_started",
  "payload": {
    "account_id": "account_id",
    "object": {
      "session_id": "session_id",
      "rtms_stream_id": "stream_id",
      "server_urls": "wss://rtms-sjc1.zoom.us/...",
      "signature": "auth_signature"
    }
  }
}
```

Meetings and webinars are identified by `meeting_uuid`, but Video SDK payloads use `session_id` instead, and the HMAC signature must use `session_id` in its place.